`--yes` is the `claude plugin install` flag that accepts an install command for you. It matters for Claude Code plugins with a `command` source, which install by running a command that their marketplace names. Normally `claude plugin install` displays that command and asks you to accept it before running it. A script has nobody to answer the prompt, so pass the flag there:

```bash
claude plugin install <name>@<marketplace> --yes
```